**Does the sample Zoom RTMS config in the Zoom plugin detect the spoken language by itself? I figured it would switch if someone starts talking in Spanish.**

It doesn't; the example pins transcripts to English. In the partner-built Zoom plugin, part of Anthropic's knowledge-work-plugins repository, the `transcript` block of the complete `mediaParams` configuration looks like this:

```javascript
transcript: {
  content_type: 5,  // TEXT
  src_language: 9,  // English
  enable_lid: false
},
```

A `content_type` of 5 marks the data as text, and `src_language: 9` requests English. The `enable_lid` flag toggles Language Identification, which is enabled by default, and the example turns it off. Setting `src_language` together with `enable_lid: false` forces a fixed language. If you want automatic language switching, leave `enable_lid` enabled.